**Three proposed shortcuts in a Claude cost migration, triaged**

A team moving a Claude app from an older model and prompt to a current one wants fewer eval runs. A cell below means one model × effort pairing, and the incumbent is the cell currently winning.

**Shortcut 1: tune the prompt once, then carry it to whichever model wins. Rejected.**
Prompt gains have not transferred between models. Two model families showed gains of +30 and +15 points, each tied to its own model, and a newer model's failure mode turned out to be beyond the reach of prompting. The model gets frozen first, and iterative prompt tuning follows.

**Shortcut 2: rely on the light mechanical audit done before the grid to rescue cheap cells. Unproven.**
Two pieces of evidence bear on this. The measured rescue, in which a mid-tier model's low-effort cell rose from 0.64 to 0.98 in one migration, came from a round-3 cleanup built on transcripts with the model frozen. It says nothing direct about the audit alone, which remains untested for this purpose. The supporting hint is an earlier program in which audited cells far outscored swap-only cells (model changed, prompt untouched) on the same eval. It suggests that the audit recovers much of the gap, but a plan should label it suggestive, not measured.

**Shortcut 3: after the prompt climb, retry one cheaper cell and skip repeating the grid. Accepted.**
This is the standard procedure. If the single cell passes and costs less than the incumbent, it becomes the configuration that the final confirm run tests. If it fails on either count, the incumbent stands and the model × effort search is not reopened.